**Q: PHP SDK, Claude Managed Agents: what does the agent create call look like, and what do I get back?**

Call `$client->beta->agents->create()` (the beta namespace) with named arguments for the name, model, system prompt and tools. With PHP SDK 1.0.0 or later:

```php
use Anthropic\Beta\Agents\BetaManagedAgentsAgentToolset20260401Params;
use Anthropic\Beta\Agents\BetaManagedAgentsWebFetchToolConfigParams;
use Anthropic\Beta\Agents\BetaManagedAgentsWebSearchToolConfigParams;

$agent = $client->beta->agents->create(
    name: 'Release Helper',
    model: 'claude-opus-5-6',
    system: 'You are a helpful coding assistant.',
    tools: [
        BetaManagedAgentsAgentToolset20260401Params::with(
            configs: [
                BetaManagedAgentsWebFetchToolConfigParams::with(enabled: false),
                BetaManagedAgentsWebSearchToolConfigParams::with(enabled: false),
            ],
        ),
    ],
);
```

The returned object exposes `id` and `version`. Read them as `$agent->id` and `$agent->version`. You pass those values when starting a session against that version of the agent, and again when updating the agent later, so store them after creation.